Incognito chats in Claude don't support Claude Science. Claude Science is the feature, turned on in Claude, with which Claude writes and runs Python code, R code, and shell commands in Anthropic's cloud or on your own compute. To use it for an analysis, start the conversation in a chat that isn't Incognito.